When `first_message_rewritten` appears (kind `blocks_modified` or `blocks_removed`), the opening user message of a Claude API conversation held context rebuilt from live state, such as environment details, instructions or a session date. Moving text out of that message mid-conversation counts as the same break. Preserved thinking needs the history before replayed `thinking` blocks unchanged, so announce context once and freeze it. Send later changes as an appended message describing the delta. A file or stored memory the user wouldn't expect Claude to trust goes only in a `tool_result` block.